Turn views in Claude Code's diff panel and diff dialog, the two views that `/diff` opens, show the edits from one turn at a time. They become available once Claude has edited files. Their content comes from Claude's file edits and not from git. As a result, a change Claude makes through a shell command is absent from the turn views and appears only under `Current`, the working-tree view.